After a resource is first set up in the Model Context Protocol (MCP) project, its access may change, its ownership may be transferred, and it may need cleanup. Automation is expected to support those later stages as well as the initial setup, and any step that still needs manual action is expected to be documented. The MCP Infrastructure Working Group holds this as one of its success criteria.